Mei maintains the MCP server behind her company's Claude connector, while a separate identity team owns the authorization server. When she hears that customers will soon be signed in with no consent screen, she assumes she must teach her tool handlers to parse a new kind of credential.

The new credential goes to the authorization server. Under Enterprise Managed Auth, available on Claude Team and Enterprise plans, Claude presents the connector's authorization server with a signed JSON Web Token (JWT) called an identity assertion. The authorization server validates the assertion and returns an access token. What arrives at Mei's MCP server is the same kind of bearer token it would receive after the interactive OAuth flow. The task of accepting and validating assertions therefore belongs to the identity team's authorization server.